Before printing a trail guide that Claude drafted for a nature reserve, volunteer coordinator Hamid needs to decide whether the text is fit for visiting families. Until now his test has been whether it "reads nicely."

A sharper test is Product Discernment, one of three types of Discernment (the evaluation of AI work) in the AI Fluency framework from Claude Academy's AI Fluency Framework Foundations course. Product Discernment looks at the quality of the actual output in terms of accuracy, appropriateness, coherence and relevance.

Hamid applies each one. For accuracy, he checks the distances and plant names. For appropriateness, he asks whether the language suits families. For coherence, he sees whether the guide holds together from start to finish. For relevance, he looks for passages that have nothing to do with this trail.